# How to start using Claude in Excel on an inherited workbook

Claude in Excel runs inside the spreadsheet itself. It appears as a sidebar, reads the workbook's data, and edits the file in response to what you type. These steps take you from installation to a first explanation of a model that someone else built.

**1. Install it.** Get Claude in Excel from Microsoft AppSource.

**2. Open the sidebar.** With your workbook open, press the shortcut for your platform:

| Platform | Shortcut |
|---|---|
| Mac | Ctrl+Option+C |
| Windows | Ctrl+Alt+C |

**3. Ask for an orientation.** For a spreadsheet you have inherited or need to audit, this opening prompt works well:

```
Walk me through this model. What's on each tab and how does everything tie together?
```

The shorter "Walk me through this model" is also a reasonable start.

**4. Let it read the whole file.** Claude in Excel does not guess from a partial view. It goes through every tab before replying. In the Claude Academy tutorial on validating an ASC 606 revenue recognition model, the workbook had six sheets, and Claude read all six before explaining how they connected. Reading everything first has two benefits: it prevents errors caused by incomplete context, and it gives Claude the baseline it needs for the questions you ask next.

**5. Continue in the sidebar.** From here the work is a conversation. You ask questions about the data or describe a change, and Claude responds or makes the change in the same spreadsheet.